**Reconnected, and the session still waits: check what paused earlier**

A Ruby client drops off a Claude Managed Agents (beta) session just as a tool call pauses for approval. After it reconnects, that call sits in the past events rather than arriving fresh. Find it by three marks: its `evaluated_permission` is `ask`, nothing confirmed it, and it has no result. Reply as for any paused call, denying if the run is unattended. From there the tailing loop stays open through `requires_action` idles and handles later pauses at each call's own event.

```ruby
# past: the unanswered call found in history; approve is your own helper
client.beta.sessions.events.send_(
  session.id,
  events: [{type: "user.tool_confirmation", tool_use_id: past.id, result: approve(past) ? "allow" : "deny"}]
)
```